Someone else may have changed a credential's hosts or settings since you last looked, and a freshly rotated secret is used under whatever is stored at that moment. That includes the token endpoint, if the credential has one. For this reason, rotating the secret of a Claude Tag Bundle credential, which Claude uses to call an outside service from Slack, starts with reading and reviewing the credential through the Claude Tag API, a beta available only to Claude Enterprise organizations.